Nobody has touched the wine-shop recommendation widget in months. Its prompts are the same and it still sends `claude-opus-4-8` to the Claude API, yet the shop owner reports that the pairings read slightly differently this week. The developer suspects that Anthropic retrained Claude Opus 4.8.

Retraining under the same name is ruled out, because the weights for a given Claude model ID are fixed and updated versions ship under new IDs. What can change over time is the serving infrastructure, the systems around the model such as the request router, safety classifiers and sampling logic. Updates there occasionally produce minor differences in observable behavior with the ID and weights unchanged.

When a previously stable ID like `claude-opus-4-8` shows unexpected differences, an infrastructure update is the most likely cause, and that is the explanation the developer gives the shop owner.